On `FileUploadParams`, the `ExpiresInSeconds` property has both a floor and a ceiling. The floor is 3,600 seconds (1 hour), the ceiling is 7,776,000 seconds (90 days), and the value has to be a whole number. These limits apply to Claude Files API uploads made with `client.Files.Upload` in the Anthropic C# SDK, version 12.41.0 or later, with no beta header. One day sits inside the range:

```csharp
ExpiresInSeconds = 86400,
```

The seconds are counted from the upload, and the chosen value stays fixed for that file. An expiry does not guarantee deletion.